Task-ready data "without extra LLM parsing calls" is the benefit that one Claude marketplace listing attributes to a feature called focus modes. These modes tune sourcing and extraction per domain, and there are five of them, named shopping, social, news, geo and general. They belong to Nimble, the connector that gives AI agents real-time web search and extraction.